**Who starts verification and code review in Claude Code**

The decision to run verification or code review moved to the user in Claude Code 2.1.215. That release stopped Claude from launching these two skills unprompted, so they run when the user asks for them. Asking means typing the skill's command in the session: `/verify` for the first and `/code-review` for the second.